**Fountain's adoption of Claude, stage by stage**

Fountain is a small North American company in the recruiting industry whose product is a frontline workforce management platform. Anthropic's Claude Platform case study describes how the two companies partnered to co-create an AI-native Frontline Operating System, which it calls an industry first.

**Evaluation.** Fountain looked at multiple AI models and selected Claude. Its team pointed to reliable reasoning with low hallucination rates, a naturally helpful tone, and enough context capacity to process long hiring histories. The case study names no model version for these impressions.

**Prototype.** Will Jensen, Senior Director of Strategic Projects, said a working prototype went live "within a couple weeks".

**Production.** Fountain expanded to production use shortly after. Jensen credited Claude's performance with reducing the need for complex prompt engineering or fallback systems.

**Operation.** Chief Product Officer Salim Jernite said Claude enables real-time candidate screening, automated document generation and sentiment analysis at a scale that was not possible before. Internally, he said, AI tools like Claude Code let the team "launch production-ready features in days instead of weeks."

**Work in progress.** At the time of the case study, Fountain was developing fully autonomous hiring agents able to reason across systems and take action on behalf of HR teams. Jernite called Anthropic "a core partner in co-developing the next generation of our platform" and said Claude models will power the intelligence layer behind every agent, workflow and insight as Fountain builds its Frontline OS and Copilot. The companies' shared aim is to move from assistance to autonomy for the world's 2.7 billion frontline workers.